If the primary owner of a Claude Enterprise organization loses a phone, colleagues can't end that person's sessions for them. Nobody in the organization can do it from the Members page, and a `write:members` key can't do it through the Admin API, although that key works on every other member. What remains is for the primary owner to open their account settings in claude.ai and sign out their sessions personally. An attempt through the beta request `POST /v1/organizations/users/{user_id}/sign_out` fails with a 400 and the code `cannot_sign_out_primary_owner`.